A medical librarian is asked by a pulmonology team for late-stage lung cancer studies that are enrolling in their state. Her workaround is to run the same search several times with different medical terms and merge the lists in a spreadsheet.

The `search_trials` tool of Claude's ClinicalTrials.gov connector fits this job. It is the connector's primary discovery tool for the NIH/NLM trial registry. It finds trials by condition (such as "lung cancer"), intervention (a drug or treatment name), location (city, state or country), sponsor, recruitment status (such as RECRUITING or COMPLETED) and development phase (PHASE1 to PHASE4). It also supports Boolean operators and medical synonym expansion, which addresses her repeated searches for alternative terms.

With the connector connected under Settings > Connectors, she asks Claude: "Find recruiting Phase 3 lung cancer trials in Ohio."